Claude Code usage in a Claude Enterprise organization isn't tagged for spend reporting if no project or tag is set. A project here is the Claude project the usage is attributed to, and a tag is a cost-code label such as `cost_code`. Claude Code gives no warning about untagged usage unless the organization requires a tag, so admins should let their users know.